`model_id_overrides` is a setting under `inference` in the settings file of a self-hosted Claude Managed Agents server. It maps a Claude API model ID to the ID that your cloud account uses, for cases where the account has the model under a different ID from the one that the server sends. This example is for Amazon Bedrock:

```yaml
inference:
  provider: bedrock
  region: us-east-1
  model_id_overrides:
    claude-opus-5-6: us.anthropic.claude-opus-5-6
```

The two IDs in an entry must name the same model, because the server builds each request for the model that the agent names.